Matching a Glean search to entries in the server logs is done with `requestID`, and the time that the server spent processing is reported in `backendTimeMillis`. The hits themselves arrive in `results`, best match first, next to a `trackingToken` that belongs to the search as a whole. Paging information comes as `cursor` and `hasMoreResults`. Facet bucket counts appear in `facetResults` on real Glean, but compatible backends may leave them out. Together these make up the response body of `POST /rest/api/v1/search`, as documented for the enterprise-search skill in anthropics/claude-tag-plugins.